**Where is access granted for agents on Anthropic-managed Google Cloud?**

Deciding who may work with Claude Managed Agents (beta) depends on the platform that hosts them. For Claude Models on Google Cloud (Anthropic managed), the deciding system is Google Cloud IAM, so an engineer reviewing access there looks at IAM roles. The reviewer should know the limits of those roles: each one reaches all the workspaces in the project, and taking access away does not halt an agent session that is already running or a deployment that starts sessions on a schedule.